**Anthropic C# SDK 13.20.0: Project reporting**

Version 13.20.0 of the Anthropic C# SDK, released on 2026-12-10, extended the usage and cost reports along two dimensions. The reports gained filtering and grouping by claude.ai Project, and they gained filtering and grouping by Project tag. The same release added support for Project tags in the Admin API, so a C# application could work with those tags as well as report on them.